**Q: What should a lookup tool actually send back to Claude? Mine returns internal row references plus about forty columns.**

Cut it down to high-signal information. When you build the output for a `tool_result` block in the Claude Messages API, two rules apply. First, return semantic, stable identifiers such as slugs or UUIDs in place of opaque internal references. Second, include only the fields Claude needs to reason about its next step.

For an article lookup where the next step is choosing which piece to open, a slug like `spring-release-notes` and the title may be enough. Bloated responses carry two costs: they waste context, and they make it harder for Claude to extract what matters.